Naming a server after its host and port, as in `localhost:8080`, passes on Claude Sonnet 5.5 but draws a 400 error on Claude Sonnet 5.6, since the name contains a colon. No action is needed when a name is short and uses nothing beyond underscores, hyphens, digits, and ASCII letters. Names outside that pattern call for a test request and, if rejected, a new name. These rules apply to servers used through the Claude API's MCP connector.